A platform lead must estimate how long it will take to add an AI model to an existing product, and she fears weeks of rework. One data point comes from Postman, the API platform company, which integrated Claude through Amazon Bedrock. Anthropic's case study reports that Postman moved from model evaluation to a production-ready integration in hours, with no infrastructure rebuild required.

She should note the starting conditions behind that speed. Postman CEO Abhinav Asthana explained: "We were already using Opus 4.6, and Sonnet shares much of the same capability profile, so adding it didn't require rebuilding anything." He added, "Once we made the call, getting up and running was a matter of hours, not weeks." His remark describes adding Sonnet at a company that already had Claude Opus 4.6 in use.